**Both rate limit increase IAM actions are granted, and Claude Platform on AWS still shows Contact sales. What's left to check?**

Look at your organization's configuration. Three things block the **Request higher limits** form regardless of IAM permissions: HIPAA readiness being enabled, a Zero Data Retention (ZDR) arrangement, and customer-managed encryption keys (CMEK) being turned on. With any of them, the Claude Console **Rate limits** page shows **Contact sales**, or the form returns an error when you send it.

In that case, give the details the form would have collected (models, peak tokens per minute, use case and reason, expected monthly spend, contact email) to your Anthropic account representative or to Anthropic support at support.claude.com. Organizations without those settings are free to take the same route.